When the public-link option for a Claude artifact is grayed out on a Team or Enterprise plan, the person to ask is an Owner or Primary Owner. That option, "Anyone with the link," requires either that External sharing be on or that an Owner allow the specific artifact. The other choices on these plans are "Only people invited" and "Anyone at [your organization's name]," with "Only you" displayed while nobody has been added. These all belong to the "Who has access" setting.